The `id` field of the `DeletedSkill` object is deprecated. `DeletedSkill` is what the Claude API's Delete Skill endpoint (`DELETE /v1/skills/{skill_id}`) returns, and its `id` string holds the unique identifier of the skill. Code should read `skill_id` in its place. No information is lost by switching, because `id` always has the same value as `skill_id`.